**Getting bounding boxes that need no conversion**

A developer who wants Claude's bounding boxes or points to line up one-to-one with a local image needs the local image and the processed image to be identical. Claude's coordinates refer to the picture after it has been resized to fit the model's native resolution. Doing that resize yourself ahead of the upload to the Claude API removes the difference. This technique, called pre-resizing, is the most dependable way to work with the returned coordinates.